A formal freedom-to-operate opinion requires a comprehensive search, full claim construction and element-by-element infringement analysis by registered patent counsel. A triage of potentially blocking patents is a first look and does not meet that standard, so it is never presented as such an opinion under any circumstances. Within the ip-legal plugin of Anthropic's claude-for-legal repository, this refusal to issue an FTO opinion is what the `/ip-legal:fto-triage` skill calls the plugin's loudest guardrail.